**When an MCP server must refuse an introspected token**

A token should get through a Model Context Protocol (MCP) server's introspection check only if it is live, meant for this server, and unexpired. In the authorization server's response, that means `active` equals `true`, `aud` exists and includes the expected audience (normally the MCP server's URL), and `exp` lies in the future. An authorization server may omit `aud`, `scope` or `exp`, since RFC 7662 doesn't require them, so verify that yours sends them and turn on whichever are absent. Refuse any token whose response is missing `aud` or `exp`.